**Designing my users table for signing in with Claude with `offline_access`. Where does the refresh token show up, and do I need a history of them per user?**

It arrives in the token response, when your back end sends the authorization code and code verifier to `auth.claude.com`. With **Offline access** turned on in the app's **Permissions** tab and `offline_access` in `scope`, that response adds a `refresh_token`. Hold on to it while you validate the ID token.

At the final step, where you create or link the account, store the token with the user's `sub`. No history is called for, because the new token takes the place of any earlier one. Expect possible changes, as signing in with Claude is a Beta Service.